An events company has described its venue-research agent in Terraform and now wants the same code to make the agent begin working. The developer scrolls through the provider's resource list looking for a block that kicks off a run, and finds none.

That absence is expected. In the Anthropic Terraform provider (`anthropics/anthropic`), Managed Agents sessions, the runs that put an agent to work, aren't resources. There are two routes, depending on the need.

For a run started on demand, the configuration outputs the values that a session needs, and the application passes them to the SDK's method for creating a session. The required values are the agent's `id` and the `environment_id`.

For runs that repeat, such as a weekly check of new venues, the developer uses a scheduled deployment instead, which is the way to start sessions on a schedule.